**Questions a new Claude Enterprise Owner asks about Inference hooks and the Compliance API**

*Are these two names for one product?*
No. Both exist for security, legal, and compliance teams in Claude Enterprise organizations, yet they act at different times, do different jobs, and have different callers.

*When does each one come into play?*
Inference hooks sit inline: governed prompts, those behind a user's conversation or session, go to an AI security server (an HTTPS service run by the organization or its security vendor) before inference runs. The Compliance API comes in afterward, once events have happened.

*Someone wants last quarter's session transcripts. Where do those come from?*
Use the Compliance API, the right choice whenever the need is to audit or export past events. Its reach spans users, projects, files, chats, activity, and session transcripts.

*What will I have to set up for Inference hooks?*
Configuration has four parts:

- Allow Inference hooks for the organization.
- Set up the AI security server and test it.
- Decide what to check and how failures are handled.
- Enforce verdicts.

All of this needs the `organization:manage` permission in claude.ai, held only by the Owner and Primary owner roles. **Check prompts and tool calls** is on by default, and `tool_call` events additionally need **Validate tool calls**.

*Can uploaded files be checked as well?*
Partly. File checks, a beta part of Inference hooks that depends on the **Check files** setting, look at files that members upload on claude.ai. Some uploads fall outside them, as do some other ways that content reaches Claude.

*Do Inference hooks work on Amazon Bedrock or Google Cloud?*
They don't. Claude Platform organizations, which have API access through the Platform, are also out of scope.